Seconds, in a latency report for a Claude API workload, are reserved for things that were actually timed. A proposed change with no timing behind it gets a relative size instead: largest, medium or small. If reading the code suggests that prompt caching would help, for instance, the report gives that change one of the three sizes and attaches no figure in seconds. The rule keeps an estimate from looking like a measurement.